**`tool_result`-only user messages for programmatic calls**

A `tool_result` block returns a tool's output to the Claude API. In programmatic tool calling, which lets Claude's code call your tools inside a code execution container and requires `code_execution_20260120` or later, it is the only block type allowed in the user message that answers pending programmatic calls. A `text` block cannot sit beside it in that message. A valid message looks like this:

```json
{
  "role": "user",
  "content": [
    {
      "type": "tool_result",
      "tool_use_id": "toolu_def456",
      "content": "[{\"customer_id\": \"C1\", \"revenue\": 45000}]"
    }
  ]
}
```